**Code review: accessibility and presence variables in Claude Code project settings**

The change adds this block to the repository's Claude Code project settings:

```json
{
  "env": {
    "CLAUDE_AX_SCREEN_READER": "1",
    "CLAUDE_AX_ANNOUNCEMENT_HOLD_MS": "15000",
    "CLAUDE_CODE_ACCESSIBILITY": "1",
    "CLAUDE_CLIENT_PRESENCE_FILE": "~/.at-desk"
  }
}
```

**`CLAUDE_AX_SCREEN_READER`: wrong location.** Claude Code ignores it in project and local settings, so export it in your shell instead. There, `1` produces flat text with no decorative borders or animations, and `0` forces screen reader mode off even if `axScreenReader` is `true`. The `--ax-screen-reader` flag outranks it. The minimum version is v2.1.181.

**`CLAUDE_AX_ANNOUNCEMENT_HOLD_MS`: wrong location and over the cap.** Project and local settings are ignored for this one too. It controls how long the screen stops updating after you approve a plan in screen reader mode, with a default of `1000` milliseconds and a cap of `10000`, so `15000` cannot take full effect. It requires v2.1.288 or later.

**`CLAUDE_CODE_ACCESSIBILITY`: confirm the intent.** This variable serves screen magnifiers such as macOS Zoom. It keeps the native terminal cursor visible and turns off the inverted-text cursor indicator so the magnifier can track position.

**`CLAUDE_CLIENT_PRESENCE_FILE`: use an absolute path.** No shell expands values in a settings file, so `~` stays as typed; write `/home/you/.at-desk`. An external tool such as a screen-lock listener must create the file on unlock and delete it on lock. While it exists, Claude Code (v2.1.181 or later) skips Remote Control mobile push notifications for permission prompts and questions, except in server mode.